**Can I cache past an advisor result, even an encrypted one?**

*Some advisor results reach my client as `encrypted_content`. I suspect those break prompt caching. Do they?*

No. The Claude API's beta advisor tool has two caching layers that work independently: one for the executor model's prompt and one for the advisor model's transcript. Your question concerns the executor side. There, an `advisor_tool_result` block, which carries the advice, caches the way other content blocks do. Put a `cache_control` breakpoint after it in a later request and it hits.

The result variant makes no difference. Whether your client got `text` or `encrypted_content`, the executor's prompt holds the advice in plaintext, so caching works identically in both cases.